**First-run connectivity check fails in Claude Code**

If the connectivity check in Claude Code's first-run setup can't get through to `api.anthropic.com` or to `platform.claude.com`, it directs the user to Claude Code's network access requirements, the list of URLs the tool depends on. Administrators should allowlist those URLs in their firewall rules and in their proxy configuration. Containers and other restricted networks are the environments where doing so is especially important.